A paralegal inherits an AI governance setup from a colleague and wants to check whether it was configured for a law firm or for a company's legal department. He needs to know where that answer was saved.

The ai-governance-legal plugin from Anthropic's claude-for-legal repository keeps its practice profile, a plain-text file written by the cold-start interview, at:

```
~/.claude/plugins/config/claude-for-legal/ai-governance-legal/CLAUDE.md
```

The cold-start-interview skill records the practice setting in two places there. The first is the `**Practice setting:**` line under `## Company profile`. The second is the structure of the `## Governance team and escalation` section. For a solo practitioner or a small firm without a hierarchy, for example, that part is written around consultation triggers rather than internal approval levels. The record matters because every skill in the plugin checks the escalation matrix before telling a user to loop in someone above them.